**Showing stakeholders the goal in motion**

During a live conversation about whether a fundraising campaign is feasible, a development director may want to drag the goal in front of stakeholders so that they see the prospect requirements shift. The interactive gift pyramid that Claude draws inline in the Claude app, with its tiers of gifts and prospects, can be carried into such a meeting. The step to take is asking Claude to turn the pyramid into an artifact.